**The `pluginSuggestionMarketplaces` managed setting**

`pluginSuggestionMarketplaces` is a managed setting, meaning one that admins control, added in Claude Code 2.1.152 on May 27, 2026. It acted as an allowlist of organization marketplaces. Plugins from the marketplaces on that list were the ones permitted to be suggested through Claude Code's context-aware tips.